`NewCacheControlEphemeralParam`, a function in the Claude Go SDK's `anthropic` package, returns the marker that tells the Claude API to cache prompt content. The marker uses the default TTL (time to live), which is 5 minutes. Its result is assigned to the `CacheControl` field of a block, for example a system prompt block.

```go
System: []anthropic.TextBlockParam{{Text: longSystemPrompt, CacheControl: anthropic.NewCacheControlEphemeralParam()}},
```